**Channel instructions limit in Claude Tag**

The channel instructions limit in Claude Tag was changed to 8,192 characters by the Claude Code 2.1.290 release (October 5, 2026). It had previously been measured in bytes, and counting characters gave non-English text the same room. The release also added a character count beside Save on the Configure page.